Renée ran `/claude-api user-profiles` in Claude Code on her pet-boarding intake assistant, which uses Amazon Bedrock, and ticked the customer-attribution task as done.

Part of it remains. User profiles attribute Claude requests to end customers, here the kennels. The subcommand writes code that puts each user profile ID where the platform requires, which on Bedrock is the request body. It doesn't link accounts, projects or organizations.

Renée still has to link each AWS account that sends IDs to the Anthropic organization that creates her user profiles. She should settle on that organization carefully first, because she can't unlink an account or project herself. If she also serves kennels on the Claude API, the right choice is the organization serving them there, and not one kept for her own usage.